The cleanup job for a fitness app's preview environments sometimes crashes halfway and gets rerun. Its author added a lookup before every removal to avoid retiring the same Claude access grant twice, and wonders why retired items vanish from listings.

For Workload Identity Federation (WIF) resources in the Claude Admin API (service accounts, federation issuers and federation rules), removal is archiving, which is a soft delete. Archiving is idempotent, so archiving an already-archived resource succeeds and the lookup can go. This Python SDK call, made with an `org:admin` OAuth token, archives a rule, the binding between an identity provider and a non-human identity, and is safe to repeat:

```python
client = anthropic.Anthropic()

rule = client.organization.federation.rules.archive("fdrl_01ABCDEFabcdef0123456789XY")
```

The vanishing is the default behavior: lists hide archived resources. Passing `include_archived=true` on the list request includes them.